**Q: I'm building a browser app on Zoom's Video SDK and using Claude to help. Does the Zoom plugin have anything on getting video onto the page?**

Yes. The Zoom plugin is a partner-built Claude plugin kept in Anthropic's knowledge-work-plugins GitHub repository, under `partner-built/zoom-plugin`. Its video-sdk skill includes a video-rendering guide for the Zoom Video SDK for Web, stored at `skills/video-sdk/web/examples/video-rendering.md`. The guide is built around one method, `attachVideo()`, and shows how to use it for your own camera, for remote participants, and for people who already had video on when you joined. It also covers the `VideoQuality` levels, a strategy for choosing among them, and the setup that HD video needs.